A delete marker is all that Anthropic's maintenance role adds when it deletes an object in a customer-owned Amazon S3 bucket for Enterprise Frontier Safeguards (EFS, in beta). The bucket keeps versions, so the old version of the object stays behind the marker. At least 3 days later, the bucket's lifecycle rules permanently delete that old version, and afterward they remove the marker.